**Why does my tunneled MCP call need an extra header when ordinary requests don't?**
*A colleague's code has `mcp-client-2026-09-15` in it, and I'd like to know what it does before I reuse it.*

That value is a Claude API beta header. Beta headers give you access to experimental features and new model capabilities before they become part of the standard API. MCP tunnels on Claude Platform, which connect a workspace to private Model Context Protocol (MCP) servers, are a research preview, and Messages API requests that use them must carry one such header. `mcp-client-2026-09-15` is one accepted value; `mcp-client-2026-11-21` and `mcp-client-2025-11-20` are the others. It travels in the `anthropic-beta` header. In the Python SDK, it goes in this argument to `client.beta.messages.create`:

```python
betas=["mcp-client-2026-09-15"],
```